The Anthropic Terraform provider (`anthropics/anthropic`) doesn't retry most create operations after a server error or a dropped connection. A create is the request that makes a new object for a resource block during `terraform apply`. After either failure the object might already exist, so sending the request a second time could produce two copies. The provider skips the retry to avoid such duplicates.